**A pairing session: why the append sits at the top of the loop**

Two engineers were reading a manual tool loop that used the Claude Go SDK:

```go
client := anthropic.NewClient()
messages := []anthropic.MessageParam{
    anthropic.NewUserMessage(anthropic.NewTextBlock("Summarize this week's Go release news.")),
}
pauses := 0
for {
    resp, err := client.Messages.New(context.Background(), anthropic.MessageNewParams{
        Model:     "claude-opus-5-6",
        MaxTokens: 16000,
        Messages:  messages,
        Tools:     tools,
    })
    if err != nil {
        log.Fatal(err)
    }
    messages = append(messages, resp.ToParam())

    if resp.StopReason == anthropic.StopReasonPauseTurn {
        pauses++
        if pauses > 5 {
            log.Fatal("turn still paused after 5 resumes")
        }
        continue
    }
    pauses = 0
    // tool handling follows
}
```

**Junior:** There is only one API call here.

**Senior:** One call site, run on every pass. The client and the opening user message are built once, and each iteration sends the model, `MaxTokens`, the current history and the tools.

**Junior:** Why record the response before looking at it?

**Senior:** The assistant turn belongs in the history before any tool call is processed. `resp.ToParam()` makes that one line, because it turns the `Message` we received into a `MessageParam` we can send.

**Junior:** The pause branch adds nothing to `messages`. Is that a bug?

**Senior:** No. `pause_turn` means a server-side tool, one that runs on the API side like web search or code execution, reached its iteration limit. Re-sending continues the turn, and the paused response is already appended.

**Junior:** Could it pause forever?

**Senior:** This loop allows five resumes in a row and then fails. Any unpaused response sets `pauses` back to zero.

**Junior:** Is anything missing?

**Senior:** Containers. Once a response has one, its ID must go on every later request, resumes included. This code does not do that yet.